`off()` is the client method in the Zoom Video SDK for Web that removes an event listener, the counterpart of `on()`, which registers one. It takes the event name and the handler function. The Zoom plugin's event-handling guide, in Anthropic's knowledge-work-plugins repository, says to use `off()` for cleanup in order to prevent memory leaks.

```javascript
// Remove event listener
client.off('event-name', handlerFunction);
```